The `/onboarding` skill in Anthropic's HR plugin (`human-resources`, in the GitHub repository anthropics/knowledge-work-plugins) builds an onboarding plan for a new team member and asks the user for five inputs. Under the heading "What I Need From You" it lists the new hire's name (who is starting), the role (what position), the team they are joining, the start date and the manager.